**Can I pass `C05HJKL6MNP` straight into a Claude Tag channel update?**

*Q: I assumed Slack's channel ID is the identifier everywhere. Isn't it?*

Channel updates take a different ID. The Claude Tag API (beta, Claude Enterprise organizations only) identifies a Slack channel by an ID that starts with `slch_`. Slack's own workspace and channel IDs serve as filters for finding it. In the Python SDK, with an Enterprise Admin API key in `ANTHROPIC_API_KEY`:

```python
import anthropic

client = anthropic.Anthropic()

page = client.beta.organization.claude_tag.slack_channels.list(
    slack_workspace_id="T01ABCD2EFG",
    slack_channel_id="C05HJKL6MNP",
)

for channel in page.data:
    print(channel.id)
```

Read `channel.id` from the items in `page.data`, store the `slch_` value, and use it for later settings changes. An empty list means the channel needs to be set up first, though in a Slack Enterprise Grid you should look under the Grid's ID before doing that.